A support director at a software company has written guidance for Claude in the support team's Slack workspace and fears it has replaced the company-wide guidance. In the Anthropic Terraform provider's `anthropic_beta_claude_tag_slack_workspace` data source, this text is `settings.instructions`, a string of instructions for Claude, and it does not work by replacement.

Instructions add up. The text of every settings level that sets it is joined, broadest first. This differs from `enabled`, `environment_id`, `guest_policy` and `model`, where the nearest settings level that sets the value decides. To see what applies once the organization's Slack defaults are taken into account, the director's engineer sets `include_inherited = true`. The `sources.instructions` list then shows every settings level that contributes text, broadest first, in the order the text is joined.